You have a WebP image and want to know whether it bears the signed manifest that the Claude API attaches to supported media from the code execution sandbox. Keep in mind that the manifest is lost if someone took a screenshot, changed the format, re-encoded the file, or stripped its metadata, so its absence doesn't show that Claude was uninvolved. The check itself is an inspection of the file's Content Credential with any C2PA-compatible tool, such as c2patool, an open-source command-line utility.